**Q: Where do I actually manage groups in Claude, and who's allowed to? I can't find the spend limit settings on the Groups page.**

That's because they live on two different pages with two different permissions. Groups and group spend limits are both features for organizations on the Claude Enterprise plan. Groups are managed in Organization settings > Groups, which is open to Owners, Primary Owners, and custom roles whose Identity & Access permission is set to "Can manage." Group spend limits are managed in Organization settings > Usage, which is open to Owners, Primary Owners, and custom roles whose Billing permission is set to "Can manage." If you hold a custom role, check which of those two permissions it includes.